After asking a client for a language model generation, a Model Context Protocol (MCP) server gets back an object such as this one:

```json
{"role": "assistant", "content": {"type": "text", "text": "The capital of France is Paris."}, "model": "claude-3-sonnet-20240307", "stopReason": "endTurn"}
```

The generated text sits in `content`, with `role` set to `"assistant"`, `model` set to `claude-3-sonnet-20240307` and `stopReason` set to `"endTurn"` in this example. Those four fields make up the client's result for a `sampling/createMessage` request, part of the Sampling feature deprecated as of protocol version `2026-07-28`.